One limit of Claude Tag read-only mode concerns Claude Tag Bundles, which give Claude access to things such as repositories. The mode allows some Bundle changes, so people can still widen Claude's access while it is on. To catch some of those changes, have the pipeline that calls the Claude Tag API (beta, Claude Enterprise only) compare each Bundle's repositories, plugins, credentials, and domains with what it set.